At Tomás's company an administrator manages plugins for Claude Cowork, and the Product Management plugin isn't available to him yet. He has heard about its `/write-spec` skill, which interviews a product manager and drafts a spec, and he assumes his spec must wait until the admin acts.

He doesn't need to wait, because the plugin is optional for writing a PRD (product requirements document) in Claude Cowork. A plain prompt that asks for the interview and the draft works without it. Tomás puts his template and a recent PRD in a folder, points Cowork at it, and types:

```
Write a PRD for the invoice-reminders problem. Interview me first about the problem, who hits it, the constraints, and how we'd measure success. Then draft it in prd-template.docx, call out the goals and non-goals, and flag every open question for design review.
```